# Questions about proxy scope in Claude Desktop on 3P

**I set `HTTPS_PROXY` in Claude Code managed settings. Why does `pip` in a task ignore it?**
Proxy variables in those settings reach only the agent, the Claude Code engine that runs sessions. They have no effect on the app itself, on the sandboxed shell where task commands execute, or on other traffic that bypasses the app proxy.

**What does the sandboxed shell follow instead?**
On Linux, commands such as `curl`, `pip`, `npm` and `git` connect directly. On macOS and Windows, they follow a PAC (proxy auto-configuration) script only for as long as the sandbox has its copy of the script. Whatever the platform, `allowedEgressHosts` still applies inside the sandbox, ahead of any proxy.

**Do the managed variables ever apply outside the agent?**
There is one case. In Claude Desktop 20.24353.0 or later, while a proxy is pinned from managed configuration, they also cover the Git fetches and pushes that the app itself performs for local Code sessions. Add a host to `NO_PROXY` if Git can't reach it through the proxy.

**Can I exempt a whole subnet in the agent's `NO_PROXY`?**
No. The agent compares IP addresses literally and does not support CIDR ranges such as `10.0.0.0/8`.

**Does `*` work in `NO_PROXY`?**
It turns the agent's proxy off completely when it is the entire value. As one item in a list, it is not a wildcard.

**My marketplace `credentialHelper` script can't reach our token server. Why?**
The proxy variables that a plugin marketplace's helper script receives are resolved for the marketplace's host, yet the script uses them for every host it calls. When the token-issuing server needs another proxy, set it within the script.